**Pausing someone's access to Claude without removing them (Enterprise plans)**

Some people need Claude only at intervals, such as a contractor between assignments or a team member who works with it intermittently. A Claude Enterprise organization can suspend such a person's access temporarily and still keep them as a member, so there is no need to remove them from the organization. The option that does this is called **No seat assigned**.